**My manager says we're using "the Anthropic managed Claude on Google Cloud." I'm writing the requirements for our Python app and can't tell what to install. Help?**

Install `anthropic[google_cloud]`. Claude Models on Google Cloud comes in two variants, one Anthropic managed and one Google managed, and the Anthropic Python SDK has a distinct pip extra for each. The `google_cloud` extra goes with Claude Models on Google Cloud (Anthropic managed), which is the one your manager named. The `vertex` extra goes with Claude Models on Google Cloud (Google managed), so it is the wrong choice for your setup.

```bash
# Claude Models on Google Cloud (Anthropic managed)
pip install "anthropic[google_cloud]"

# Claude Models on Google Cloud (Google managed)
pip install "anthropic[vertex]"
```